**How many API calls does it take to put a Claude Platform workspace under our own KMS key, and in what order? Python, please.**

Three Admin API calls: create, validate, attach. The feature is called a customer-managed encryption key (CMEK), and the calls need an `org:admin` access token. With an AWS KMS key:

```python
import anthropic

client = anthropic.Anthropic()

external_key = client.organization.external_keys.create(
    display_name="<friendly-name>",
    geo="us",
    provider_config={"type": "aws", "kms_arn": "<key-arn-from-create-key-step>"},
)

validation = client.organization.external_keys.validate("ekey_<id>")

workspace = client.organization.workspaces.update(
    "<workspace-id>", external_key_id="ekey_<id>"
)
```

Use the `id` returned by the first call wherever `ekey_<id>` appears, and check `validation.status` before going on. The third call is permanent: attaching a key can't be undone, and if the key is deleted, Anthropic can't recover the data it protects.